An entry in a `fallbacks` list configures one attempt of server-side fallback, the Claude API beta that retries refused requests. It takes five keys: `model`, `max_tokens`, `thinking`, `output_config` and `speed`. Any other key returns a 400 error.

```json
{"fallbacks": [{"model": "<permitted fallback model>", "max_tokens": 1024}]}
```

The list isn't always run to its end. If the requested model or a fallback model refuses with a category that is excluded from server-side fallback, the API returns that refusal and tries no more models.